Admin and Billing are different roles in a Claude organization (a company's organization account with Anthropic), yet the Claude Platform OAuth beta groups them under a single word. A member with Billing and a member with Admin both count as an administrator. Treat that meaning as specific to Claude Platform OAuth. Its other defined terms, including connection, identity provider, and user profile, likewise have their stated meanings only there.